`usage.cache_creation_input_tokens` is the Claude API response field that counts tokens the current request wrote to the prompt cache. Those tokens are billed at the write premium, about 1.25×. In a steady multi-turn loop the number should stay small compared with the whole conversation. Its expected size is roughly the previous assistant output plus the input that was just appended, because earlier history is read from the cache and does not need writing again.